**PDF processing in Claude**

PDF processing in Claude depends on page count. For an uploaded PDF of 100 pages or fewer, Claude analyzes both the text and the visual elements, such as images, charts and graphics. For a PDF of 101 to 1000 pages, Claude processes the text only and doesn't analyze visual elements. The dividing line falls between page counts of 100 and 101.